Four freelancers have joined a subtitle-translation studio's Claude Platform organization, two with the organization role of developer and two as users. On their first morning, none of them can reach the workspace that the studio created for its film-festival project. A workspace is a division of the organization with its own members, keys and limits.

Joining the organization is not enough for these two roles. Organization users and developers must be added manually to each workspace, and each can be assigned one of four roles there:

- Workspace Admin
- Workspace Developer
- Workspace Limited Developer
- Workspace User

Workspace Billing is not an option, since it comes only from the organization `billing` role. The studio adds each freelancer to the festival workspace and repeats the step for any further workspace. The default workspace differs: it has no member list, and access to it follows each member's organization role.